Ralph, the repeated-prompt method implemented by the Ralph Loop plugin for Claude Code, fits some kinds of work and not others, according to the plugin's README. It is good for well-defined tasks with clear success criteria, tasks requiring iteration and refinement such as getting tests to pass, greenfield projects where the user can walk away, and tasks with automatic verification such as tests or linters. It is not good for tasks requiring human judgment or design decisions, one-shot operations, tasks with unclear success criteria, or production debugging, for which the README says to use targeted debugging instead.